# Decision Guide: Errors When Integrating the Zoom Video SDK UI Toolkit

Match the symptom to its branch. The advice comes from the `ui-toolkit/web` skill of the partner-built Zoom plugin in anthropics/knowledge-work-plugins, which covers Zoom's prebuilt web video interface.

**If you see a `peer react@"^18.0.0"` error,** look at the peer dependencies of the UI Toolkit package you installed and use the React version it requires. React 18 is common.

**If TypeScript rejects the CSS import,** configure TS/CSS handling. The skill prefers a global `*.css` module declaration and says to avoid `@ts-ignore` except in throwaway demos.

**If TypeScript rejects the session config object,** type the config as `any`.

**If an API call returns HTML where JSON was expected,** check the basePath in the fetch URL. A Next.js app deployed under a subpath sets `basePath` and `assetPrefix` to that same path in `next.config.ts`, and API routes must be fetched with the full path:

```typescript
fetch('/your-app-path/api/token', { ... })
```

**If the skill's example token route answers 400 "Missing params",** inspect the request body. That route is a `POST` handler which creates the JWT (the signed token for joining a session) from `sessionName`, `role` and `userName`, and it guards its input like this:

```typescript
if (!sessionName || role === undefined) {
  return NextResponse.json({ error: 'Missing params' }, { status: 400 });
}
```

Only `sessionName` and `role` are tested there.

**If you need to know how long that route's tokens last,** the answer is two hours: `iat` is `Math.floor(Date.now() / 1000)` and `exp` is `iat + 60 * 60 * 2`.